**Q: I tweaked a certified query in Claude Data and saved it, but my version has no badge. My teammate's edits kept theirs. Why the difference?**

The outcome depends on whether the person editing has permission to certify. Certified queries, in beta in Claude Data, are the official queries your data team has approved, and charts built on them carry a badge. When someone with permission to certify publishes changes, the certified query itself is updated, which matches what your teammate saw. Someone without that permission is still able to save changes, but their version won't have the certified badge. If you lack permission to certify, that explains your result.